**Stopped sandboxes in openshell-policy**

The openshell-policy reference in anthropics/claude-quickstarts never deletes the NVIDIA OpenShell sandbox of a finished Claude Managed Agents session, because the session relies on that sandbox's `/workspace` to carry on later. Stopped sandboxes therefore accumulate. The pile has a cost: the audit collector, the service that records the connections OpenShell allowed or denied, keeps one stream open for every sandbox that exists, and the OpenShell gateway permits 1,024 on a connection. The README tells operators to delete old sandboxes on a schedule.